Weeks after she pitched an improvement, a sales manager opens the released feature and barely recognizes her idea. Dr. Thomas Kelly, co-founder and CEO of Heidi, has a name for this: the "broken telephone problem." In "The Claude Code guide for startups" (August 20, 2026), he described how a new idea used to travel from the person who had it to a PM (product manager), then a designer, then an engineer. The essence got lost in that chain, and shipping took weeks.

Kelly said Claude Code solved this for Heidi: "Claude Code collapses that chain." In his account, the person who actually understands the problem can ship a PR, or pull request, and bring in designers and engineers for the parts where their expertise matters. Under that arrangement, the sales manager would start the change herself instead of handing off a description.